`confidence` and `is_leading_candidate` decide how the claude-for-manufacturing skill `supplier-quote-request` frames its work on a supplier-caused flag. `confidence` takes `high`, `medium` or `low`, and `is_leading_candidate` is a boolean for whether the determination was the top-ranked causal chain. If `confidence` is `low`, or `is_leading_candidate` is false, the skill degrades: it proceeds as an exploratory alternate-source search and labels it as such, not as a response to an established supplier failure.